Reading a gateway log, an identity architect at a bank notices that agent names begin with an unfamiliar scheme. He asks where it comes from and how strictly the names are matched.

In the Claude Tag Custom Gateway sample (GitHub repository anthropics/claude-tag-wif-gateway-sample), the `wimse://` subject prefix is the Workload Identifier URI form defined by the IETF WIMSE working group (draft-ietf-wimse-identifier). It is a single named constant in `gateway/constants.py`. The gateway checks that scheme, and a subject pin, a config entry for one token subject, matches the full identifier exactly, as that draft specifies.

Two optional mappings behave differently. The `organization_principals` mapping is a deliberate policy exception that matches one organization's complete prefix, anchored at `/agent/`. The channel mapping does not match the identifier at all.